# Default model changes in the compliance activity feed

Anthropic's Compliance API lists activities through `GET /v1/compliance/activities`. When an administrator changes the default model setting of an organization or a role, the feed records an activity of type `org_model_default_updated`. Its fields describe whom the default covers, what was done, how firmly it applies and which models remain selectable.

**Scope.** `principal_type` is `"org"` when the default covers the whole organization, `"rbac_role"` when it covers a single role, or `"unspecified"`. `principal_id` is the tagged ID of that organization or role. The organization or role named this way is called the principal. The activities `org_model_low_agentic_mode_updated` and `org_model_router_updated` carry the same pair of fields.

**Action.** `action` takes the value `"set"`, `"cleared"` or `"unspecified"`. The optional `default_model` field, a string or null, names the chosen model when the action is set.

**Enforcement.** The boolean `override_user_selection` tells whether the default is enforced as a fixed default. A fixed default resets members' own model selections at the start of each new conversation.

**Per-model access.** The optional `model_access` array lists the access overrides set for the principal, and it is absent when no overrides are configured. Each entry has these fields:

| Field | Type | Meaning |
|---|---|---|
| `api_name` | string | The model that the decision applies to |
| `enabled` | boolean | Whether members with this principal may select the model |
| `max_effort_level` | optional string or null | The highest effort level that members may select for this model, when capped |

As an illustration, a record with `principal_type` `"rbac_role"`, `action` `"set"` and `override_user_selection` true shows that one role received a default model that is enforced as fixed.